**Q: What sections does the `/pre-meeting` prep doc have?**

The `/pre-meeting` skill in Anthropic's Claude for Financial Advisors plugin builds a prep document for a client review meeting. After an unnumbered Executive Summary and Data Note, it has eight numbered sections, in this order:

1. Client Snapshot
2. Relationship Signals
3. Since We Last Met
4. Portfolio Review
5. Planning Opportunities
6. Proposed Agenda
7. Talking Points & Anticipated Questions
8. Action Items (draft — confirm in meeting)

The last heading carries its own caveat: the action items are pre-drafted next steps that get confirmed in the meeting.